Marisa writes backend services and is blind. When she tried Claude Code in her terminal, her screen reader struggled with output that moved around and carried a lot of decoration, and she lost track of who was speaking. She wanted something that behaved like an ordinary old terminal program, with text that arrives line after line.

The Claude Code CLI has a screen reader mode for this. It takes Claude Code back to a basic terminal experience: the output is plain, sequential text, visual embellishments are left out, and labels and cues are added. The mode needs Claude Code version 2.1.181 or later. Marisa can try it for a single session with this command:

```
claude --ax-screen-reader
```